The levers for an oversized noise floor (the half-width of an eval's paired-difference 95% confidence interval) have a cost order. For an eval of a Claude API application, they run as follows:

1. Add reps, the repeated runs of each case. This is the cheapest option, and paired designs make reps go further.
2. Add cases.
3. Replace a binary metric with a pairwise or continuous one.
4. Trim to discriminating cases while iterating, then confirm on the full set at the end.